The `app.kubernetes.io/component` label identifies the Claude Enterprise MCP tunnel Helm chart's other pods, beyond the tunnel pods, and it's how you select them when writing egress rules. In a cluster with default-deny egress, those rules are yours to write. Pods labeled `setup` need DNS, the Kubernetes API server, and either `api.anthropic.com` on port 443 or your forward proxy. Pods labeled `cert-renew` need DNS and the Kubernetes API server.